Archive is the terminal lifecycle operation for a scheduled deployment in Claude Managed Agents (beta), the object that creates agent sessions on a cron schedule. Once it is applied, the schedule stops, and the deployment accepts no further modification. Anything that might have to be undone calls for pause (`client.beta.deployments.pause(id)`) and not archive. The Python SDK form is a single call with the deployment ID:

```python
client.beta.deployments.archive(deployment.id)
```